`"type": "cloud"` inside `config` marks a Claude Managed Agents environment as a cloud environment (beta `managed-agents-2026-04-01`). The cURL call below creates one named `my-dev-env` by posting to `/v1/environments`. Its `networking` object has the type `limited` and sets both `allow_package_managers` and `allow_mcp_servers` to `true`. `HEADERS` is a bash array holding the common headers.

```bash
HEADERS=(
  -H "Content-Type: application/json"
  -H "x-api-key: $ANTHROPIC_API_KEY"
  -H "anthropic-version: 2026-10-21"
  -H "anthropic-beta: managed-agents-2026-04-01"
)

curl -X POST https://api.anthropic.com/v1/environments \
  "${HEADERS[@]}" \
  -d '{
    "name": "my-dev-env",
    "config": {
      "type": "cloud",
      "networking": { "type": "limited", "allow_package_managers": true, "allow_mcp_servers": true }
    }
  }'
```